# Decision guide: where does this Claude Code setting belong?

Claude Code reads each kind of configuration from a specific place, and content in the wrong place has no effect.

| What you are adding | Where it goes | Where it does not work |
| :- | :- | :- |
| Global `permissions`, `hooks`, or `env` | `~/.claude/settings.json` | `~/.claude.json` |
| Project or user hooks | The `"hooks"` key in `settings.json` | A standalone hooks file |
| A skill | `.claude/skills/name/SKILL.md` | `.claude/skills/name.md` |
| Project MCP servers | `.mcp.json` at the repository root, under `mcpServers` | Under `.claude/`, or in `settings.json` |
| User-scoped MCP servers | Added with `claude mcp add --scope user` | An `mcpServers` key in `settings.json` |

The two similar names in the home directory are different files. `~/.claude.json` stores app state and UI toggles, so permissions or hooks written there are ignored.

Hooks have one exception to the rule in the table: plugins, and only plugins, load a separate `hooks/hooks.json`.

A skill has to be a folder that contains `SKILL.md`. A loose Markdown file directly inside `.claude/skills/` does not show up in `/skills`.

MCP servers need the right key as well as the right file. VS Code's `mcp.json` nests servers under a top-level `servers` key, and Claude Code never loads servers placed there. `settings.json` does not read `mcpServers` at all.

When the same key is set in several settings files, precedence picks the value. `settings.local.json` wins over `settings.json`, and both win over `~/.claude/settings.json`. If a value in the correct `settings.json` seems to have no effect, look for that key in `settings.local.json`.